**Breaking connector usage out per member**

Finding out which members of a Claude Enterprise organization used a given connector takes a per-member grouping on the beta Get Connector Usage endpoint, called with a `read:analytics` key:

```
GET /v1/organizations/analytics/connectors?group_by[]=user_id
```

Members are identified by a tagged id such as `user_...`, returned in each row's `user_id` field. Requests that skip this grouping do not receive the field. The same tagged id form is what the `user_id` dimension of `filter[]` takes.